A software engineer at a hospital hears that a physician built a patient follow-up tool in a week, and he asks a colleague whether people like him are about to become unnecessary. The Code with Claude session on PostVisit AI, listed on claude.com, takes up that question and argues the opposite: engineers matter more, not less. That position is the session's own claim.

The session follows a practicing cardiologist through the full loop, starting from a clinical frustration and ending with shipped software. It also covers two topics the engineer would want addressed. One is EHR integration, which means connecting the tool to electronic health record systems. The other is HIPAA, the US health privacy law. The session treats the build story, these two subjects and the role of engineers together.